**Where the old order screen goes**

Warehouse staff keep an order screen open next to their Claude conversation. When Claude looks up a second order, a new screen takes its place. The developer, Mateo, assumed that the first one was gone, then found it back among the messages.

Each screen is an MCP App view, one rendered instance of the app's UI, and Claude opens a new view for each new tool call. A new view that supports `fullscreen` can replace a view open in the side panel (when both come from the same connector) or full screen. A replaced view that supports `inline` returns to the conversation, and its `displayMode` becomes `inline`.

Mateo makes the view lay itself out again on `hostcontextchanged`, using the `width` and `maxHeight` of `containerDimensions`. He also stops the replaced view from acting on outdated order data.